**Q: Can a Claude Code skill tell what effort level the session is running at?**

It can, starting with Claude Code 2.1.120. That release, dated April 28, 2026, let skills reference the current effort level by writing `${CLAUDE_EFFORT}` in their content. Put the placeholder in the skill's text wherever you want to refer to the level, for example:

```
The current effort level is ${CLAUDE_EFFORT}.
```

The spelling needs the dollar sign and the curly braces exactly as shown. If the skill is shared with teammates, they need 2.1.120 or a later release for the reference to work, and `claude --version` shows which version each person has installed.